**Q: What is Headstart, and why does it show up among Anthropic's customer stories?**

Headstart is a software development company that builds projects for enterprise clients and is described as AI-native. Anthropic published a Claude Platform customer case study about it because Headstart uses Claude to deliver enterprise software projects in weeks instead of months. According to the case study, the company shortens development timelines for its clients while maintaining high security standards. Nicole Hedley, whose comments run through the case study, founded Headstart in December 2022. The company uses several AI models but defaults to Claude for most of its coding tasks.